**Sometimes my agent fails with "Claude Code returned an error result" instead of the exit-code error I'm used to. Should I be hunting for why the process exited?**

Read the text after the colon first. Both the Python and TypeScript Claude Agent SDKs swap the usual process-exit error for this message when the Claude Code CLI reported an error result before it exited:

```
Claude Code returned an error result: <the CLI's own error report>
```

The part following the colon is the CLI's own account of what went wrong, which makes it a better starting point for debugging than the exit itself. By contrast, a bare `ProcessError` in Python means the CLI exited without reporting an error result.